Right after a release, a travel-itinerary builder starts getting `400` responses from Claude in Microsoft Foundry. The deployment is hosted on Anthropic. The only change was tagging each request with the travel agency behind it, using IDs that the team created in its Claude API organization.

Those are user profile IDs, which attribute requests to end customers, and a missing link explains this symptom. Until the organization that holds the Foundry resource is linked to the organization that creates the profiles, a request carrying the ID of a profile from the Claude API organization returns a `400`.

The team sends its Anthropic account team the resource's Azure tenant ID and the creating organization's ID, then waits for confirmation. Once the link exists, the ID goes in this header:

```
anthropic-user-profile-id: uprof_011CZkZCu8hGbp5mYRQgUmz9
```